**Q: Is there a setting I can flip to switch my running MCP tunnel to a different certificate option?**

For an MCP tunnel in Claude Enterprise, the change is made by replacing the install. The certificate option determines where the server certificate comes from, such as the setup component issuing it or you issuing it from your own certificate authority (CA). To change it, set up a second install of the same tunnel with the new option, under its own install name and in a new directory. Then remove the first install, normally after the second one passes the setup page's tool call test. The procedure covers both Helm and Docker Compose installs.